**`managedMcpServers` and `orgPluginSettings`: wider permission coverage**

`managedMcpServers` and `orgPluginSettings` can carry MCP tool permission entries in third-party (3P) deployments of Claude Desktop. Version 2.110.0 (2026-09-15) made those entries apply to MCP servers from any installed plugin, including servers that run locally. The release also made permission rules apply to tools whose names contain characters such as dots or spaces.